Lena is testing an auction viewer built on the Zoom Video SDK for Web. The viewer only listens for custom messages and never sends any, so its author left out the line that fetches the sending object. Now the "connected" indicator stays grey for the whole session.

The indicator depends on `command-channel-status`, the event that reports whether the command channel, the SDK's path for custom data within a session, is connected. The Zoom plugin's Web example, in Anthropic's knowledge-work-plugins repository, warns that without a call to `getCommandClient()` after joining, the channel may never connect and this event will never fire. The call activates the channel, so it is needed here too.

```javascript
await client.join(topic, jwt, userName);
const cmdClient = client.getCommandClient();
client.on('command-channel-status', (status) => { /* ... */ });
```

Lena's bug report can ask for that middle line to be restored.